# Questions about DMs, channels and Claude Tag limits

Claude Tag is Claude in Slack. Its spend limit is the organization's monthly cap on use of the shared usage balance.

**Does my private chat with Claude count against the spend limit?**
If you have connected a Claude account, it doesn't. Your one-to-one DM bills to your own seat, and your seat's usual limits apply.

**What if I haven't connected an account?**
Then your one-to-one DM is billed to the organization's usage balance, and the cap on it is the limits for each member.

**Is a group DM handled like a one-to-one DM?**
No. Group DM work bills to the organization's usage balance. It is held to the spend limit and also to the **Default spend limit**, which applies to each group DM.

**What caps work in a channel?**
The organization's spend limit caps it, together with any per-channel limits.

**Why did a warning appear in the channel when the work was in someone's thread?**
Spend limit heads-ups are posted at the top level of whichever channel Claude was working in when usage crossed the threshold. Everyone in that channel sees them, not just the people in the triggering thread.

**Will my one-to-one DM ever post such a warning?**
Usage in a one-to-one DM with Claude doesn't post one.

**How do I recognize a heads-up, and who can act on it?**
It starts with `:warning: Heads up` and names the share of the limit used. It also says that an Owner of your Claude organization can raise the limit.